**Q: What counts as an anomaly for the session-report skill? Any actual thresholds?**

There are five patterns, three of them with numeric thresholds. The session-report skill in Anthropic's `anthropics/claude-plugins-official` repository tells Claude to look for these in Claude Code usage data when writing the report's findings:

- A project or skill consumes a disproportionate share of tokens.
- The cache-hit rate is below 85%.
- A single prompt accounts for more than 2% of total tokens.
- A subagent type averages more than 1M tokens per call.
- Cache breaks are clustering.

The first and last patterns come with no number attached. Findings go in the template's `<!-- AGENT: anomalies -->` block.